Picture a smart-home agent that asked to read the thermostat, got its reading, and then had the whole turn declined: the reading plus a new instruction from the homeowner. The developer's first idea is to throw away everything that was just sent.

That discards too much. The agent runs on a message thread (Messages API beta `message-threads-2026-08-12`, model `claude-opus-5-6`), sending `thread` from its own Python code. After a response with `stop_reason == "refusal"`, that thread should not be continued, and the next turn should leave out or rephrase the messages that were refused.

One exception applies. The stored history still ends with Claude's `tool_use`, its request to run the thermostat tool, and a pending `tool_use` still needs a `tool_result`. So the next turn drops or rewords the homeowner's instruction, keeps an answer to the tool call, and sends the full conversation rather than a continue request.